`claude-cli://open` is the start of every Claude Code deep link. Query parameters can follow, all of them optional: `q` sets the text in the prompt box, while `cwd` and `repo` set where the session starts. With no parameters, the link opens Claude Code in the user's home directory with an empty prompt:

```text
claude-cli://open
```